**Q: My support agent calls tools through the Messages API, and users just stare at a spinner for something like eight seconds. Is my UI code broken?**

The wait comes from how a non-streaming tool loop works. A Python loop that uses `client.messages.create(...)` sends a request, waits, and gets back a finished response. During those seconds Claude picks a tool and writes its input, your code runs the tool, and Claude writes the answer. Your code sees each response only once it is complete, so while Claude is writing, the UI has nothing to display. To give users something to read during the wait, stream the response, which delivers it to your code piece by piece.